A treatment name visible on a locked phone and visit advice that belongs to the dentist were two faults in one reply from Claude. Both traced back to omissions: nothing in the one-line prompt mentioned that other people might see the message, and nothing defined the reminder's scope. So the text for patient Dana Okafor listed "Root canal (second visit)" and suggested a light meal and arriving about 10 minutes early. This case is Claude Academy's appointment reminder example for Claude Platform developers.